**Throttled while under 600 requests per minute**

A client can stay inside the Claude Compliance API's shared budget of 600 requests per minute and still be refused. Deleting projects or files in the new projects experience can use up a distinct delete budget held by the parent organization. Calls to the remote (cloud) session endpoints draw on a second request budget, and listing those sessions with `order_by=updated_at` meets a lower ceiling. Security posture has its own lower limit too. Exhausting any of them returns HTTP 429 with type `rate_limit_error`.